The "work order name collision" is a hazard described in the join-keys reference of the Claude for Manufacturing `data-consolidate` skill. Maintenance systems also call their repair tickets "work orders," yet a production work order and a maintenance work order are different records with different numbering, and joining one to the other produces nonsense. The skill tells Claude to always disambiguate in output and in column naming by writing "production work order" or "maintenance work order," never bare "work order" or "WO."